**Showing the cart without taking payment**

When the shopping agent in anthropics/commerce-agents needs to put the shopper's cart on screen, it has a built-in tool for the job, and calling that tool makes no charge. The tool belongs to the presentation components, the set of tools whose output a frontend displays, alongside others such as `present_products` and `present_order_status`. Its name is `checkout`, and its effect is limited to rendering the cart.